**I have a feeling my own ad sets are bidding against each other. Can PaidSync.ai's Meta plugin for Claude spot that?**

It can, through the `meta-audience-overlap` skill in Meta Ads Skills by PaidSync.ai. The skill finds Meta ad sets that aim at the same people. It does this by comparing the targeting of each active ad set: locations, ages, custom and lookalike audiences, exclusions and interests. Pairs of ad sets that compete in the same auction are flagged. Note that the comparison is described as covering active ad sets.